**A `PreToolUse` hook script that blocks `rm` in Claude Code**

This script is for a `PreToolUse` hook on the Bash tool, which receives JSON on stdin before the tool call. It extracts `.tool_input.command` with `jq` and exits 2 to block any command that starts with `rm`. Input that `jq` can't read is blocked too. A missing command becomes an empty string, so no decision is made for it. The final `exit 0` leaves every other command to the normal permission flow.

```bash
#!/bin/bash
input=$(cat)

command=$(jq -er '.tool_input.command // ""' <<<"$input") || { echo "Blocked: can't read hook input" >&2; exit 2; }

if [[ "$command" == rm* ]]; then
  echo "Blocked: rm commands are not allowed" >&2
  exit 2
fi

exit 0
```